**Which folder do my agents and skills get copied into?**

*I'm migrating my project's `.claude/` config to a Claude Code plugin named `my-plugin`. The manifest is done. Do the old directories go inside `.claude-plugin/`? Also, I never made a commands folder, is that a problem?*

They go at the plugin root, `my-plugin/`, as siblings of `.claude-plugin`. Run these from the project root, the directory that contains `.claude/`:

```bash
cp -r .claude/commands my-plugin/
cp -r .claude/agents my-plugin/
cp -r .claude/skills my-plugin/
```

Having no commands folder is fine: leave out the command for any directory you don't have, which in your case is the first line.

To verify the result, run `ls -a my-plugin`. Every directory you copied should be listed next to `.claude-plugin`.